**I'm new to Anthropic's equity-research plugin. When the initiating-coverage skill builds the final report, it reuses the earlier company research word for word instead of rewriting it, correct?**

Yes. The plugin is part of Anthropic's financial-services GitHub repository, and the skill's Task 5 (Report Assembly) workflow has Claude copy all of the "Company 101" content verbatim into the final report. Company 101 is the company research written in Task 1, which runs 6-8K words. The workflow's list of common pitfalls includes rewriting that material. There it says to use the text almost verbatim, just reformatting it and adding charts, and to focus writing effort on the quantitative sections: projections, scenarios and valuation.